# Before and after: failure handling in Claude Code 2.1.143 to 2.1.145

Several changes in these three releases of Claude Code altered what happens when an operation fails, stalls or returns nothing.

| Situation | Earlier behavior | New behavior | Version |
|---|---|---|---|
| A whole-file read exceeds the token limit | The Read tool gave a hard error. | The tool returns a truncated first page with a "PARTIAL view" notice. | 2.1.145 |
| A search finds nothing (exit code 1) | It was reported as a command failure. | It is no longer reported as a failure. | 2.1.144 |
| The stream stalls before a response | A slower non-streaming request followed. | Streaming is retried once. | 2.1.144 |
| SDK/headless startup waits for MCP servers | The pre-wait blocked before the first turn. | The pre-wait overlaps startup. | 2.1.144 |
| `git worktree remove` fails | Cleanup fell back to `rm -rf`. | That fallback no longer happens. | 2.1.143 |

Each row has a stated scope. The "no matches" change covers four commands: `egrep`, `fgrep`, `git grep` and `git diff`. It arrived with a related fix for spurious tool errors during search, in which viewing a file with `head` or `tail` satisfies the read-before-edit check. The changelog calls pre-response stream stalls rare, and it puts the MCP startup gain at up to 2s with slow MCP servers.

Dropping the `rm -rf` fallback prevents the loss of gitignored or in-progress files. Version 2.1.143 also offered a way to avoid worktrees for background work in repos where they are impractical: with `worktree.bgIsolation: "none"`, background sessions edit the working copy directly without `EnterWorktree`.